**Q: Is there a header or request flag so that only our batch jobs go through Enterprise Frontier Safeguards, while interactive calls skip it?**

Enterprise Frontier Safeguards (EFS, in beta) is turned on per workspace on Claude Platform on AWS, so the dividing line is the workspace and not the individual call. After you turn it on for a workspace, it applies to every request to every model sent there. To split your traffic, use separate workspaces: send the batch jobs to one that has EFS on and keep the interactive calls in another that doesn't. One restriction affects the layout: the Default Workspace can't use EFS, so the EFS side of the split has to be a different workspace.